A data engineer at a logistics firm wants to let Claude read one more GitHub repository and asks what condition the new addition has to meet.

The relevant call is Update Bundle Repositories, part of the Claude API's beta organization endpoints for Claude Tag. It replaces the lists of repositories that a Bundle grants Claude write access or read-only access to:

```
POST /v1/organizations/claude_tag/bundles/{bundle_id}/repositories
```

An entry that the list does not already hold must be available to the organization. The condition is stated for new entries, so it applies to the repository that the engineer is adding to the read-only list. Before sending the update, the engineer confirms that this repository is available to the organization. The same requirement covers a new entry in the write-access list.